Some obstacles to connecting a plant system belong to the customer and not to the connector builder. Choosing between two systems that each claim authority over one record is a business decision rather than a mapping decision, so the conflict gets raised openly. Vendor terms that forbid third-party access or direct schema reads are a legal matter, so work halts. ITAR or export-controlled data blocks progress until explicit clearance is given. Claude receives these instructions from the `custom-connector` skill of Anthropic's Claude for Manufacturing plugin.